A freelance infrastructure consultant named Tunde has written a small improvement for the Anthropic Terraform provider. Before signing anything, he asks whether he is guaranteeing that the code will work for everyone who uses it.

Section 6 of the project's Individual Contributor License Agreement v2.2 (`CLA.md` in `anthropics/terraform-provider-anthropic`) says that he provides his Contributions, meaning the original work he intentionally submits to Anthropic, PBC, on an "AS IS" basis. They come without warranties or conditions of any kind, either express or implied. The agreement names four examples, without limitation: title, non-infringement, merchantability and fitness for a particular purpose.

The disclaimer holds "unless required by applicable law or agreed to in writing," so either of those two things can change it. Tunde still makes representations elsewhere in the agreement, including that he is legally entitled to grant the license and that each Contribution is his original creation.